# Decision guide: which Claude Science folder to wipe

The now-closed Claude Science desktop app gives an endpoint team two possible wipe targets, with different results. The default data folder is `~/.claude-science/` (`%USERPROFILE%\.claude-science\` on Windows), and it always holds sign-in tokens and the shared package environment. The data directory holds the member's work. It is the default data folder itself unless another directory was set, so check that first.

**Before either wipe.** A wipe removes work that the member could otherwise add to Claude. Have the member add it at claude.ai/move-claude-science and copy out any other files they need from the data folder.

**Targeting the default data folder**

- The member is signed out.
- Their environments are deleted.
- Any work stored in that folder is deleted, including work from the period before another data directory was set.
- On Windows and Linux, sign-ins for custom connectors and the keys and tokens saved under **Settings > Credentials** become unreadable, wherever the data directory is located.

**Targeting the data directory**

- The member's work is deleted.
- Their custom connectors and those connectors' sign-ins are deleted.
- Keys and tokens saved under **Settings > Credentials** are deleted.
- The member stays signed in if this directory is separate from the default data folder.

Wiping only a separate data directory leaves the sign-in in place. Wiping only the default data folder doesn't protect credentials on Windows or Linux, even when the data directory is elsewhere.

**Afterward.** A member who was signed out signs in again, and sets up once more any connectors or keys that the wipe deleted or made unreadable.